Connectors is the name that Claude uses for the MCP Servers that users can instantly connect to. An MCP Server is how an application makes its tools and data available under the Model Context Protocol (MCP), the open standard for linking language models with external systems. Anthropic describes Connectors as a straightforward way to connect Claude to a person's favorite work apps.